How a person studies, what that person avoids, and whether being pushed or being scaffolded suits them are questions about an individual rather than an organization. One setup interview in Anthropic's claude-for-legal repository is built around them. While the other cold-start interviews there are said to learn an organization, the `cold-start-interview` skill of the law-student plugin states that its subject is the student.